`oxylabs-web-api` is one of the components in the Oxylabs Web API plugin for Claude. It searches the live web and reads any web page through the Oxylabs Web API, working via that API's MCP tools. Search results are ranked for the target country, and pages come back in full as clean Markdown.